**Progress updates returned as thinking blocks**

Thinking can be switched off while any short progress updates a model writes between tool calls are returned as thinking blocks; this is the 'between_tools' thinking type. The Anthropic Terraform provider reports per model whether the type is accepted, and the flag reads false precisely when sending it earns a 400 from that model. Other causes of rejection remain possible, for example an effort level the model disallows when thinking is off. The read-only Boolean lives in the `anthropic_models` data source under `items.capabilities.thinking.types.between_tools`.

```text
items.capabilities.thinking.types.between_tools
  supported  (Boolean, read-only)
```